Kwame trains new agents at his brokerage and is drafting a handout. He wants the exact names of the tools Claude has for looking people up, recording information about them and getting in touch.

The BoldTrail plugin's page in the Claude marketplace lists its tools by name. Those that concern contacts and communication include:

- `getContacts`
- `getFullContactDetailsById`
- `getContactActivityStream`
- `createContact`
- `addNoteToContact`
- `sendEmailToContact`
- `bridgeCallToContact`
- `listCampaigns`
- `assignCampaignToContact`

These sit alongside the plugin's described abilities: finding contacts, opening a full profile and timeline, adding contacts and notes, sending an email, starting a phone call, and finding a Smart Campaign to assign to a contact. Kwame's agents work in plain language, signed in with their own BoldTrail accounts, and every action is performed as that agent.